An engineering director wants Claude working in her GitLab pipelines. Her company already buys its cloud services through AWS, and a sister division has an agreement with Google Cloud. Purchasing would prefer not to onboard another vendor.

Claude Code for GitLab CI/CD, currently in beta, lets each team pick among three providers to meet data residency and procurement needs:

- **Claude API**: the SaaS option.
- **Amazon Bedrock**: IAM-based access, with cross-region options.
- **Google Cloud's Agent Platform**: GCP-native, using Workload Identity Federation.

Her team can run on Amazon Bedrock and the sister division on Google Cloud's Agent Platform, each under its existing cloud agreement. Choosing regional endpoints reduces latency and also helps meet data-sovereignty requirements.